**What is the container line in my PTC logs?**

*Ran the cookbook's PTC agent and got "[Container] ID" and "Expires at" lines. What are those?*

They describe where Claude's code runs. Programmatic Tool Calling (PTC) on the Claude API lets Claude write code that calls your tools, and that code executes in a code execution container. The container has an ID that starts with `container_` and an expiration timestamp. The Python PTC agent in the Claude Cookbook (published November 24, 2025, using claude-sonnet-4-6) logs both values after a response. One run printed:

```
[Container] ID: container_011CVSAwq5J4vNPi3A4P2Rwh
[Container] Expires at: 2025-11-24 05:41:33.430636+00:00
```

The first line identifies the container, and the second gives the time at which it expires.